The Anthropic Computer Use Demo exposes four access points once its Docker container is running. The main one is http://localhost:8080, a combined interface holding both the agent chat and the desktop view. At http://localhost:8501 only the Streamlit interface appears, Streamlit being the app used to interact with the agent loop. The desktop view alone is at http://localhost:6080/vnc.html. VNC clients connect directly at `vnc://localhost:5900`.